An accountant who automates reports wrote a Claude Code mod with a loop that keeps checking for a file. The mod vanished mid-session, leaving this line:

```
first-mod was unloaded: it crashed the hooks worker
```

Installed mods in Claude Code all share one worker thread, the hooks worker. When that worker crashes or stops responding and Claude Code traces the trouble to a particular mod, it unloads that mod and names it at the start of the line. One cause is a hook that blocks the thread, and a loop that never awaits is an example. Her loop had no `await` in it, which fits. The remedy is in the mod's own code: she fixes the hook so it no longer blocks the thread.